An infrastructure lead wants to know how much of her company's Claude traffic ran as batch work and how much was served at priority. The Claude API's Get Token Usage By Dimension endpoint (`GET /v1/organizations/analytics/usage`, in beta) splits usage this way when `service_tier` is in `group_by[]`; only then is the field populated.

```bash
curl -G https://api.anthropic.com/v1/organizations/analytics/usage \
    -H 'anthropic-version: 2026-10-21' \
    -H 'anthropic-beta: analytics-usage-cost-2026-08-24' \
    -H "Authorization: Bearer $ANTHROPIC_API_KEY" \
    -d 'starting_at=2026-09-01T00:00:00Z' \
    -d 'group_by[]=service_tier'
```

Each row's `group.service_tier` names the tier the usage was served at: `batch`, `flex`, `flex_discount`, `priority`, `priority_on_demand` or `standard`. Her report also has to handle null, which appears for usage that has no service tier, such as code execution. She authenticates with an Admin API key or a key with the `read:analytics` scope. Organizations with HIPAA readiness enabled cannot use the endpoint and get a 400 error.